**Worked resizes on the Claude API standard tier**

The standard tier, which applies to Claude models other than Claude 4.7 and later, limits an image to a 1568 px long edge and 1568 visual tokens. Under it, a 1920x1080 screenshot becomes 1456x819. The size 1568x882 might look right, but it would cost 56 × 32 = 1792 visual tokens by the formula `ceil(width / 28) * ceil(height / 28)`. A 1075x1520 scan becomes 924x1307 even though both sides are below 1568 px, since its original cost is 2145 tokens.